When a Claude Code settings file needs `defaultMode`, `additionalDirectories`, `denyInsteadOfPrompting` or `disableBypassPermissionsMode`, those keys are nested one level down. So are the rule arrays `allow`, `ask` and `deny`, and the pair `blockReadsOutsideWorkingDirectories` and `blockWritesOutsideWorkingDirectories`. `disableAutoMode` is accepted at this level too, in addition to the top level. The object that contains these keys is `permissions`:

```json
{
  "permissions": {
    "defaultMode": "acceptEdits"
  }
}
```